Ingrid writes crime novels and uses Claude to research plot details. Twice this month Claude turned down a request she considers harmless, and she has been rewording prompts by trial and error while complaining to her writing group.

Anthropic wants to hear about this by email. It welcomes reports of safety issues so that it can make its Claude models safer and more harmless, and it also asks people to write in when its safety mechanisms cause user experience problems, which is Ingrid's case. The reporting address is listed in the Claude Help Center. The key requirement is detail: a report should contain enough for Anthropic to replicate the issue. Ingrid can help by including what she asked and what came back, rather than a one-line note saying that Claude refused her.